How an organization accesses Claude Code decides which zero data retention (ZDR) offering can cover that use. There are two routes. Access with a Commercial organization's pay-as-you-go API keys leads to the Legacy ZDR arrangement for the Claude API, provided the organization has one. Access through Claude Enterprise leads to a distinct offering that Anthropic must enable, named ZDR for Claude Code on Claude Enterprise.